Five cases, each traced from the first report to its underlying cause and the relevant code, were the result Anthropic's case study reported from a two-week trial at Carvana. Every one closed in one of three ways: a filed ticket, an offered pull request, or a deliberate decision not to fix. Access during the trial was read-only and covered on-call resources such as work tickets, build history, and code. The trial took place in the wholesale platform team's intake and alert channels, and the product under test was Claude Tag.